**`get-key-policy` first, CloudTrail second**

`aws kms get-key-policy` is the starting tool for a failed attach of a customer-managed encryption key (CMEK) on Claude Platform on AWS:

```bash
aws kms get-key-policy \
  --region <REGION> \
  --key-id <KEY_ARN> \
  --policy-name default
```

Compare what it prints with the policy on the setup page. Should attaching keep failing, open CloudTrail in the key's account and locate the denied `kms:` event. That event names the calling principal. It includes the encryption context only when the call was a cryptographic one.